A chart delivered as a static image cannot be adjusted the way a native PowerPoint chart can. For visuals that stay directly editable, a user can give a prompt such as "Create a bar chart comparing Q1 to Q4 performance," or ask for a bulleted list to become a diagram or process flow. The tool that does this is Claude for PowerPoint, Anthropic's PowerPoint add-in, offered on Pro, Max, Team, and Enterprise plans.